Mei keeps a spreadsheet in which she estimates, by hand, how much text her translation service sends to Claude and gets back. Her server keeps the translated text and throws away the rest of each reply.

The figures she is guessing at are already in that reply. When generation completes, the Anthropic API sends back a structured response with three parts:

- **Message:** the generated text, delivered in an "assistant" message.
- **Usage:** the count of input and output tokens, the small chunks into which text is divided.
- **Stop reason:** why generation ended.

Mei changes her server to record the usage counts in place of her estimates and to check the stop reason, which shows whether a translation ran into the max tokens limit. The server then forwards the generated text to the client application, where the customer sees it.